An organization that wants to cap Claude Code spend on a Claude for Teams or Enterprise plan does so on claude.ai, which is the management surface for spend on those plans. The limits are set on the page at claude.ai/admin-settings/usage, reached through **Organization settings > Usage**. Organizations that use the Claude Console (API) have different controls, namely organization and workspace spend limits.